**Comparison: two routes to a monthly Zoom Video SDK total**

The Zoom plugin's minutes-calculation guide (anthropics/knowledge-work-plugins) shows how to reach a monthly count of participant-minutes, the summed session time of all participants, either by querying Zoom's API or by collecting webhook events.

| | Session Quality API | Real-time webhooks |
|---|---|---|
| Related skill | zoom-video-sdk | webhooks |
| Data origin | Zoom's sessions endpoints | Events saved by your server |
| Period | Any given year and month | The current month |

**Querying the API.** The sample lists sessions with `GET https://api.zoom.us/v2/videosdk/sessions`, passing `from`, `to` and `page_size` 300. The range runs from the first to the last day of the month, and `new Date(year, month, 0).getDate()` supplies the last day. Each session's participants are then fetched and their minutes added to the total.

**Collecting webhooks.** Here the application holds the state itself. One Map stores active sessions by session id, and each session has another Map of participants by `participant_id`, with join and leave times. The sample keeps all of this in memory, and the guide says production code should use a database. Reporting happens through `GET /usage/current-month`, which selects records for sessions begun on or after the first of the current month and returns the period, the session count, the total participant-minutes and the records themselves.

Besides the two skills in the table, the guide lists zoom-rest-api as needed, for the Reports API.